`coordinator` is one of two types that the Claude Managed Agents (beta) API accepts for an agent's `multiagent` block; the other is `multiagent_20261001`. A `coordinator` agent can delegate to subagents that the developer lists, and it can consult an advisor model for guidance, as a `multiagent_20261001` agent can. It has two limits. It can't start workflow runs, in which a program written by the agent runs many agents in the background, and it can't define subagents itself. On Amazon Bedrock, `coordinator` is the only accepted type, and advisor models are not available there.